Working through tool use with Claude in Python, as the Claude with Amazon Bedrock course does, involves some notebook setup alongside the tools themselves. Three helper functions are defined there, named `add_user_message`, `add_assistant_message` and `chat`. Ahead of those definitions, the notebook creates a client with `boto3`, and the service it targets is `bedrock-runtime`.